**Q: I manage a few brand accounts and I'm careful about what I let tools do. Am I right that the Instagram Insights – Automations.app plugin only reads data and doesn't change anything?**

That is right. The Claude marketplace listing describes Instagram Insights – Automations.app as "Nine read-only skills for reporting and experiments." A skill here is one named component of the plugin that handles a particular job, such as instagram-insights-audit or instagram-audience-growth. All nine are described as read-only, and their purposes are reporting and experiments. The data comes from one of two places: authorized exports, or data that is already available in your host. The plugin is meant for Instagram professional accounts.